**I've been assuming a Claude Code skill is something Claude spawns to go off and do work, like an agent. Have I got that right?**

No, that describes agents. The example-skill template in Anthropic's claude-plugins-official repository separates three kinds of extension by how they come into play. Commands are user-invoked. Agents are spawned by Claude. Skills, as the template describes them, are "model-invoked capabilities that Claude autonomously uses based on task context." What a skill supplies is contextual guidance, which Claude incorporates into its responses. In the template's account, then, a model-invoked skill comes into use because of the task at hand, without the user invoking it and without Claude spawning an agent.